**Asking Claude to build a budget spreadsheet with a built-in Skill**

To have Claude produce an Excel workbook through the API, a request has to select the built-in Excel Skill and supply a tool for running code. The Claude Skills Cookbook shows this with the prompt "Create an Excel file with a simple budget spreadsheet", sent to `claude-sonnet-5-5` with `max_tokens` set to 4096. Two arguments to `client.messages.create` enable the Skill: `container`, which points to `xlsx` at version `latest`, and `tools`, which adds code execution.

```python
container={
    "skills": [
        {"type": "anthropic", "skill_id": "xlsx", "version": "latest"}
    ]
},
tools=[{"type": "code_execution_20250825", "name": "code_execution"}],
```